Get External Key on Google Cloud (Anthropic managed) retrieves a Claude external key config through `claude.googleapis.com`. The URL names the Google Cloud project and the `global` location, then appends the path `/v1/organizations/external_keys/$EXTERNAL_KEY_ID` after `claudeOrganization/invoke`. The bearer token comes from a `gcloud` command.

```bash
curl https://claude.googleapis.com/v1/projects/$ANTHROPIC_GOOGLE_CLOUD_PROJECT/locations/global/claudeOrganization/invoke/v1/organizations/external_keys/$EXTERNAL_KEY_ID \
    -H 'anthropic-version: 2026-10-21' \
    -H "Authorization: Bearer $(gcloud auth application-default print-access-token)"
```